**`servers/add` in the MCP Inspector CLI**

`servers/add` creates an entry in the MCP Inspector's catalog of named servers. The command takes the target, any environment values given with `-e`, the flag `--method servers/add`, and the entry's name in `--server`. This example saves the stdio command `node build/index.js` with the variable `API_KEY` under the name `my-server`:

```bash
mcp-inspector --cli node build/index.js -e API_KEY=secret --method servers/add --server my-server
```

With an in-memory secret store, the CLI refuses a write that supplies `-e` values, since the secrets would be lost at exit.